Running a first trial of a commerce agent on Claude is possible with only two working pieces: search and product details. The remaining parts can be stubbed for the pilot. This partial approach applies to the backend interface of Claude for commerce, Anthropic's open-source blueprint, which is the interface that you implement over your own services when adapting the reference by hand.